A chat thread concluding a design review, an email carrying the updated spec, the revised document in cloud storage and the related task changes all describe one project, so a digest should show them together. An example heading, "Project Aurora", gathers exactly those four entries. Merging related activity this way, with topic, project or theme as the organizing unit in place of the originating tool, is an instruction to Claude in the digest skill of Anthropic's Enterprise Search plugin.